Oleg has been checking his Python MCP server's tools with throwaway scripts that hard-code inputs and print outputs. Every new tool means another script.

The MCP Inspector, included in the Python MCP SDK, replaces them with a form in the browser. He starts it with `mcp dev mcp_server.py`, connects to his server and then:

1. Goes to the Tools section.
2. Selects a tool, which opens its testing interface.
3. Fills in the required parameters.
4. Runs the tool and reads the results.

The run button is "Execute Tool" in version 2, which `mcp dev` now starts and which needs Node.js 22.19 or later. In version 1 it was "Run Tool", and the tools only appeared after clicking "List Tools"; version 2 lists them without that button.